# Briefing: Four Assumptions to Avoid With Claude Models API Data

Some fields in the Claude Models API come with conditions that affect how client code should read them.

**That the list of model lines is fixed.** `ModelLine` identifies a Claude model line. Its values are `"haiku"`, `"sonnet"`, `"opus"`, `"fable"` and `"mythos"`, five in all, and more lines may be added as new values.

**That one thinking key predicts another.** The `ThinkingTypes` object states which `thinking.type` values a model accepts on requests. Its keys are to be read separately. It is possible, for instance, for `disabled` to be true while `enabled` is false.

**That a model without thinking reports `disabled` as false.** The `disabled` key refers to thinking type 'disabled', meaning thinking turned off. On a model that does not support thinking, the key is true. It is false exactly when a request sending 'disabled' gets a 400 from that model.

**That a true key means the request will go through.** The `between_tools` key, for another thinking type that has thinking turned off, follows a matching rule: it is false exactly when a request sending 'between_tools' gets a 400 from the model. A true value for this key or for `disabled` therefore shows that the model accepts the type, and no more than that. A request using either type can still be rejected for a different reason. One such reason is an effort level that the model does not allow when thinking is off.